A game studio's tools programmer, Ingrid, labels each scratch directory with the name of whoever started the Claude Code session. One morning she finds a directory called `null`.

Her wrapper script, which runs inside the session before Claude starts, used `jq -r`. With `-r` alone, a missing claim prints the literal string `null` and exits zero, silently passing a bad value downstream. In a Claude Code self-hosted environment (public beta on Team and Enterprise plans), this command extracts the creator's identity from the session token:

```bash
"$CLAUDE_RUNNER_CLAUDE_BIN" self-hosted-runner decode-token | jq -re '.act.email // .act.sub'
```

The `decode-token` subcommand of the runner binary prints the token's claims as JSON. The filter prefers the email address and falls back to the `act.sub` subject, which is `user:<id>` or `agent:<id>`. Using `jq -re` makes a missing claim cause a non-zero exit that her script can catch.